**We want detailed tracing and raw API body logging for everyone who works in our repository. Is the project's `.claude/settings.json` the right place to switch those on in Claude Code?**

It isn't, because those variables export session content, and Claude Code doesn't let a checked-out repository control that. The `env` block of project settings (`.claude/settings.json`) and local settings (`.claude/settings.local.json`) can't set these three:

* `OTEL_LOG_RAW_API_BODIES`
* `ENABLE_BETA_TRACING_DETAILED`
* `BETA_TRACING_ENDPOINT`

The last two are the pair for detailed beta tracing. If a project or local file lists any of the three, Claude Code drops it and logs a warning that `claude --debug` shows. Each developer can set them in the shell or in user settings (`~/.claude/settings.json`), or your organization can deploy them through managed settings.